`agent_toolset_20260401` is the toolset that `ant beta:worker run` serves, and the agent in Anthropic's claude-quickstarts self-hosted Docker demo pins it explicitly in `agents/sandbox-demo.md`:

```yaml
tools: [{type: agent_toolset_20260401}]
```

The pin matters because a server-default toolset includes tools that the worker, the process inside each per-session container, does not own. A session given such a toolset stalls on those tools.